More people wanted to attend Code with Claude than the space could hold, according to Anthropic, which hosts that series of developer events. Anthropic's response to the demand was to put a second event on the calendar alongside the original one in San Francisco, London and Tokyo. That additional event is called Extended.